**Do the Helm chart's network policies keep a Managed Agents sandbox away from services listening on my Kubernetes nodes?**

Don't count on them for that. The network policies in `cma-sandboxes`, Anthropic's chart for running one self-hosted sandbox per Claude Managed Agents (beta) session, don't cover the ports that the cluster's own nodes listen on. This holds on every kind of cluster: GKE, Amazon EKS, or any other. Choosing the `fqdnGke` egress mode on GKE with Dataplane V2 doesn't change it.

Isolating the nodes is your responsibility. The Kubernetes install guide in the `anthropics/anthropic-cli` repository on GitHub addresses it under the heading "Node isolation you own".